**For our Claude Mythos 5.2 service I'd rather fail loudly in testing than lose reasoning unnoticed. Can I pick, and can I audit what happened?**

You can do both. Claude Mythos 5.2 has preserved thinking, so a returned thinking block fails the prefix check when `system`, `tools` or an earlier message has changed. The `prefix_mismatch_behavior` setting chooses what follows: either the request gets a 400 error, or the Claude API drops the failing blocks. The error is the loud option you want. Dropping avoids the 400, but it has a cost, so don't regard it as a free fix. For auditing, read `input_transformations` in the response, which lists the thinking blocks that the API dropped or let through.